`created_at`, `archived_at` and `expires_at` are the three timestamps in the Claude Admin API's `BetaOrganizationTunnelCertificate` object, which the deprecated, beta Create Tunnel Certificate endpoint returns for an MCP tunnel. Each is an RFC 3339 datetime string. `created_at` records when the certificate was registered. `archived_at` records when it was archived and is `null` if it is not archived. `expires_at` gives the expiry time and is `null` if the certificate does not expire.